**Q: I'm writing a parser for the response I get when I look up a single Claude model. What shape should I expect at the top level?**

The Get a Model endpoint of the Claude Models API, `GET /v1/models/{model_id}`, returns a `ModelInfo` object. Its example 200 response has eleven top-level fields: `id`, `capabilities`, `created_at`, `deprecated_at`, `display_name`, `lifecycle`, `line`, `max_input_tokens`, `max_tokens`, `retires_at` and `type`. The value of `type` is `"model"`.

In that example, `capabilities` is a nested object, `max_input_tokens` and `max_tokens` are numbers, and `created_at`, `deprecated_at` and `retires_at` are timestamp strings such as `"2026-09-21T00:00:00Z"`. The remaining fields hold short strings, for example `"display_name": "Claude Opus 5.5"`.